**The remote server behind TestDino's agent access**

AI coding agents reach TestDino test data through a remote MCP server whose code is published on GitHub at testdino-hq/testdino-mcp. The README for TestDino Plugins, TestDino's official plugins and integrations, rates this server as Stable. Only one integration appears in that README's list of plugins and integrations, and it is this server, named testdino-mcp.